# Two config files compared: hub profile and shared company profile

Running `/legal-builder-hub:customize`, a skill of the Legal Builder Hub plugin in Anthropic's claude-for-legal repository, adjusts a single profile setting with no need to redo the cold-start setup interview or edit YAML by hand. A section name or a description of the change can be passed as an optional argument. The skill tells Claude to read two files at the start, and they differ in scope.

| | Hub config | Company profile |
|---|---|---|
| Path | `~/.claude/plugins/config/claude-for-legal/legal-builder-hub/CLAUDE.md` | `~/.claude/plugins/config/claude-for-legal/company-profile.md` |
| Location | The plugin's own folder | One level up |
| Scope | The Legal Builder Hub plugin | Shared across all 12 plugins |

**The hub config acts as a precondition.** If it is missing, or if `[PLACEHOLDER]` values remain in it, the skill has Claude send the user to `/legal-builder-hub:cold-start-interview` first, since customize only adjusts a profile that already exists.

**The company profile holds the shared facts.** Company name, industry, jurisdictions, practice setting and stage live there. A change to any of them is written to `company-profile.md`, and the skill has Claude add a note: "This change affects all 12 plugins — any plugin that reads your jurisdiction footprint now sees [new value]."

The editing procedure the skill lays out puts confirmation before the write. Claude's steps are to display the present value, ask what should replace it, describe the downstream effect, get confirmation and only then save. Changes are handled one at a time.